Ship brokers using a maritime software product expect charter-party summaries to say "laytime" and "demurrage", the way the firm's own lawyers do in their reference summaries. The developer, who generates summaries with Claude Opus 5.6 through the Claude API, keeps a hand-made list of terms and searches each output for them.

BLEU scores address this goal more systematically. BLEU was originally developed for machine translation, but it can be adapted for summarization tasks. It measures the precision of n-gram matches (matching runs of consecutive words) between the generated summary and the reference summaries. The higher the score, the more the generated summary shares phrases and terminology with the reference.

Adding BLEU to the empirical evaluation of the prompt lets the developer compare prompt versions on wording. For content coverage, ROUGE, which focuses primarily on recall, is the useful companion metric.